**Why is there no `client.beta.sessions.resources.create` in the TypeScript SDK? I need to attach a file to a Claude Managed Agents session.**

The method is named `add`, not `create`. Use `client.beta.sessions.resources.add` in TypeScript or Python, or `client.Beta.Sessions.Resources.Add` in Go. It maps to the AddResource operation of Claude Managed Agents (beta), `POST /v1/sessions/{session_id}/resources`, which attaches a `file` or `github_repository` resource to the session.

Two limits apply. AddResource does not attach `memory_store` resources, since those attach only when the session is created. And self-hosted environments reject both `file` and `github_repository` resources, so attaching your file won't work for a session running in one. The SDK sets the `anthropic-beta: managed-agents-2026-04-01` header on this call automatically.